# Risk management agents in the middle office

Anthropic's guide "The AI investment firm" has a chapter on risk management in the middle office. It reports that risk teams are building agents that keep context from one day to the next. In the guide's account, a typical agent works with the risk managers on the firm's own data and helps them explain how risk changed each day across asset classes.

The guide names four main use cases:

1. Drafting daily risk commentary
2. Investigating limit breaches
3. Designing and testing new stress scenarios
4. Validating models and monitoring counterparties

The first of these shows the typical pattern most directly. Each morning an agent reads three kinds of data: positions, sensitivities (measures of how a position's value responds to market moves) and market data. It also reads the results of the firm's coded checks, which test the firm against its risk limits, its investment guidelines and its concentration limits. Those checks are code that the firm runs, and the agent takes their results as an input.

From this material the agent produces three things. It explains what changed, broken out by desk and by asset class. It flags positions that are close to a limit. Finally, it drafts the sign-off commentary, which is the written account of the day's risk that goes to the risk managers.